Porting a Claude Enterprise spend limit script from the Anthropic SDK or the `ant` CLI to plain cURL takes away a convenience. Those two clients attach the API version header to Spend Limits API requests automatically, and cURL does not. The hand-written request must state the version itself and must also supply the credential. The Enterprise Admin API key goes in the header named `x-api-key`, and the version goes in the header named `anthropic-version`, sent together on the same request.